Re-opening a document and re-reading exactly the span that was quoted is possible only if the citation is precise. The normalization pass, which checks the table after the sub-agents return their rows, depends on that precision, so each cell must cite a section number, heading or page reference a reviewer can navigate to. In the tabular-review skill of Anthropic's corporate-legal plugin (claude-for-legal repository), this citation is the `location` field.